A finance contractor is filling in a comparison sheet for a startup client. The rows for entries, reports, settings and files are done, but three are still blank: alerts, outstanding tasks, and a way to ask for help when something goes wrong.

For QuickStart, the accounting plugin for Claude, each blank row has a matching tool name. Besides its record, report, preference and attachment tools, the plugin lists three more:

```
notifications
todo_list
submit_contact_support_request
```

He enters `notifications` in the alerts row, `todo_list` in the tasks row and `submit_contact_support_request` in the help row. Because QuickStart's Claude marketplace listing at claude.com/marketplace/plugins/quickstart shows these tools by name only, he records the names exactly and marks the matching as based on them.